**Is a junior developer ready for this?**

Luis has made a few Claude API calls and knows how messages with `user` and `assistant` roles are formatted, but he has never written threaded code. His team lead asks him to stop their recipe-planning chatbot from losing track of long conversations, and Luis wonders whether he is out of his depth.

He meets the knowledge requirements of the Claude Cookbook recipe "Session memory compaction" (January 2026). The recipe asks for a basic understanding of Claude API usage and message formatting. Familiarity with Python threading concepts is helpful but not required, even though the recipe builds its conversation summaries on a background thread.

Three tools are required:

- Python 3.11 or higher
- An Anthropic API key
- The Anthropic SDK

If his laptop still runs Python 3.10, Luis needs to upgrade before starting.